Ninety seconds is the figure Anthropic uses to illustrate a good first session in Claude Cowork: a user types `/morning-briefing`, receives something useful in that time, and returns later. The opposite case is a user who has no idea what to do and closes the app, which Anthropic names the cold-start problem. Its remedy is to have pilot champions use pre-configured plugins, a pro-tip from Phase 1 of the Claude adoption roadmap in "Claude for the financial industry."